**Case Study: A Company That Both Buys and Builds**

Larkfield Software uses Claude in two ways. Its engineers work with a vendor's coding assistant, and the company also sells a drafting tool that it built on Claude. The coding assistant vendor asks Larkfield to apply to Anthropic for Enterprise Frontier Safeguards (EFS), a beta feature.

That request decides the route. Because a vendor asked, Larkfield applies from the vendor's link. Without such a request, it would follow the standard "Apply for Enterprise Frontier Safeguards" process. Had Anthropic approved Larkfield earlier, the company would only link its organization and finish setup, skipping the application.

The form asks about the drafting tool. Larkfield's Product team states that people outside the company use it, says whether they can prompt the model, and adds a link to the tool with a short description. Cloud admins gather the IDs of Larkfield's other Claude organizations, AWS accounts and Azure subscriptions that use Claude, and the project numbers of its Google Cloud projects that do.

A product manager asks whether approval would let Larkfield advertise EFS to buyers of the drafting tool. It would not. Approval through the vendor covers only Larkfield's internal use, which the application has the company confirm. Offering EFS to customers requires Anthropic to approve the company for that purpose.

Larkfield also checks with the vendor, since requests through the coding assistant receive EFS only if the vendor supports it. Its lawyers note that the beta is provided under the company's agreement with Anthropic, such as the Internal use only terms, the Commercial Terms of Service and the Service Specific Terms.